**An extra group in a workflow's progress view**

An unexpected standalone group in the progress view of a Claude Code dynamic workflow can come from a title mismatch. The script's JavaScript body names agent groups by calling `phase()`, and any title lacking a matching declaration is shown as its own separate group. A call to `phase('Verify findings')` is not matched by an entry titled `Verify`, because the titles have to be identical. The declarations to check are the `phases` entries in the script's `meta` block.